# Worked example: a "Summarize with Claude" shortcut on iOS

Dana reads long articles on her iPhone and wants a summary of any passage she highlights. Claude for iOS provides an App Intent named "Ask Claude," which sends a message to Claude and appears as an action in Apple's Shortcuts app. The feature is available on iOS 18 and above.

She builds the shortcut this way:

1. She opens the Shortcuts app and taps "+" to create a new shortcut.
2. She adds the "Share" action and selects her preferred input type.
3. She adds the "Ask Claude" action and writes this prompt in it:

```
Please summarize the following text: [Shortcut Input]
```

4. She names the shortcut "Summarize with Claude."
5. She takes the optional step of adding the shortcut to her Share Sheet for easy access.

From then on, Dana selects text anywhere in iOS, taps the Share button, and picks "Summarize with Claude" to get a summary.

Two details govern what happens on each run. The request goes to the default model she sees when she opens the Claude app, which holds for "Ask Claude" both inside shortcuts and on its own. The message also counts toward her overall usage limit, as all messages sent through the "Ask Claude" intent do.

Dana's shortcut uses one Claude action, but "Ask Claude" is a building block for larger workflows. She could chain a second "Ask Claude" action after the first, combine Claude with other apps and actions, create an automated workflow, or process the response further. The messages sent by any added "Ask Claude" actions would count toward her usage limit too.